A grant-finding service for small charities runs on Claude Managed Agents. Its main agent writes a plan for each search and launches it, and helper agents then do the legwork. Wanting a smaller bill, the developer is about to shorten the main agent's instructions.

Editing first means editing blind. With dynamic workflows in Managed Agents, the agent writes a workflow and starts a workflow run. That workflow is what starts the run's agents, and those agents spend tokens.

So the cost profile asks whether the agent starts workflow runs. If it does, read the workflow that the agent wrote before changing either the agent or the application code. One caution applies: reading the workflow is a paid model call. It counts as spend, and anyone doing the cost review on another person's behalf gets approval for it first.